`max_list_cost`, a field of the `budget` object that sets a Claude Managed Agents session's spend ceiling, is checked when the budget is replaced through the beta Update Session endpoint on Amazon Bedrock (`POST /anthropic/v1/sessions/{session_id}`). The request fails with a 400 error if `max_list_cost` is at or below the session's consumed list cost. It also fails with a 400 if the session has used a model that has no list price. Sending `null` skips both checks, and on a session with no budget it changes nothing.

```json
{"budget": null}
```